# Worked Example: Fixing Image and PDF Errors in a Claude Messages API Request

A developer sends `POST /v1/messages` a request holding product photos and PDF manuals, some given by URL. It is rejected four times with HTTP 400, and each time `error.details.error_code` points to a different repair.

**First attempt: `media_download_failed`.** One photo could not be downloaded from its URL. This code means that trying again is not expected to help, so the developer looks up the blocks listed in the error's `paths`. The options are to fix each URL, send the content another way, or remove the block. The URL has a typo, and the developer corrects it.

**Second attempt: `image_dimensions_too_large`.** The longest side of a photo exceeds the image size limit. The developer scales every image in `paths` until neither side is larger than `max_side_length_pixels`. Removing the image would also have worked.

**Third attempt: `media_processing_failed`.** This code covers content that is corrupt, is not the kind of file its block takes, or cannot be rendered. One manual is corrupt, so the developer replaces it. Each block in `paths` must be replaced or removed before the retry. Token counting behaves more narrowly here: it stops at the first PDF that fails and lists only that block.

**Fourth attempt: `document_text_limit_exceeded`.** The PDFs together hold too much text. The same code appears when cited documents and web search results could be split into too many sentences. The fix is to send less text, so the developer drops the manuals that the question does not need.